**Q: I was going to give Claude Cowork only our finalized policies and leave out the junk folder of random scans and downloads. That's cleaner, right?**

Include the junk folder. When preparing for an audit with Claude Cowork in the Claude desktop app, point Claude at the mess and not just the polished files. A "to be organized" folder full of random scans and downloads is exactly where to start, because Claude can make sense of poorly named files from their content. A document called "scan0042.pdf" tells you nothing by its name, but Claude reads what is in it to work out what it is, then categorizes and renames it with the rest of your audit documents.